Calibration against human labels validates an LLM judge, a model used as grader, in a Claude Platform eval. The judge is run on a few dozen cases that a human labelled independently, and the agreement is reported. Agreement well below about 90% on clear-cut cases means that the judge prompt needs another iteration before its scores can steer changes. The reported number is also what lets a cautious owner trust a judge-graded taste metric at all.